**Proxy options by runtime in the Anthropic TypeScript SDK**

`dispatcher`, `proxy` and `client` are the three runtime-specific keys that configure a proxy in the Anthropic TypeScript SDK (`@anthropic-ai/sdk`). Each one goes inside the `fetchOptions` object.

| Runtime | Key in `fetchOptions` | Value |
| --- | --- | --- |
| Node.js | `dispatcher` | a `ProxyAgent` from `undici` 7 |
| Bun | `proxy` | a URL string |
| Deno | `client` | an HTTP client from `Deno.createHttpClient` |

The Node.js entry names a version for a reason. On Node.js 22 and 24, the `ProxyAgent` in `undici` 8 doesn't work with the built-in `fetch`, which the SDK uses.